A connector object in the `data` array of a List Connectors response (`GET /v1/organizations/connectors`, Claude API) describes one remote MCP server that an organization added for its members. Its fields are `id`, `created_at`, `created_by`, `directory_connector`, `enabled`, `installation_source`, `managed_auth`, `name`, `tool_policies`, `type`, `updated_at`, `updated_by` and `url`. The value of `type` is always `connector`. The endpoint is in beta and serves Claude Enterprise organizations only, not Claude Platform (Claude Console) organizations or organizations with HIPAA readiness enabled.